**I already send `inline-tools-2026-09-15`. Is that enough to put an MCP toolset in a `tool_addition` block?**

No, it takes a second header. The beta released on the Claude API on September 22, 2026 accepted an MCP toolset as the definition only with both of these:

- `inline-tools-2026-09-15`, which lets a `tool_addition` block in a mid-conversation system message carry a full tool definition
- `mcp-client-2026-09-15`, the MCP connector's beta header

Expect an extra block type in the response too. The tool list fetched from each MCP server is recorded in an `mcp_tool_listing` block. Sending that block back on a later request pins the list to what was recorded.